`/rooms/calendar/services` is the root path of the Zoom Rooms Calendar endpoints in the Zoom API. As listed by the Zoom plugin for Claude in anthropics/knowledge-work-plugins, a `GET` on it lists calendar services. A `DELETE` on `/rooms/calendar/services/{serviceId}` deletes one service. A `PUT` on that service's `/sync` subpath starts the calendar service sync process. All paths are relative to `https://api.zoom.us/v2`.

```
GET    /rooms/calendar/services                    getCalendarServices
DELETE /rooms/calendar/services/{serviceId}        deleteACalendarService
PUT    /rooms/calendar/services/{serviceId}/sync   syncACalendarService
```